**The `` !`<command>` `` syntax in Claude Code skills**

`` !`<command>` `` is the placeholder for dynamic context injection in a Claude Code skill. Claude Code runs the shell command inside the backticks before the skill content is sent to Claude, then puts the command's output where the placeholder stood. What reaches Claude is the actual data, not the command.

```markdown
- PR diff: !`gh pr diff`
```

With that line in a `SKILL.md` body, Claude reads the pull request's diff after "PR diff:". Dynamic context injection is one of the features Claude Code adds on top of the Agent Skills open standard.